**Design note: timeline labels for Claude Design events from the Compliance API**

The timeline shows activities from GET `/v1/compliance/activities` as short sentences. This note fixes the wording for three Claude Design activity types.

**`design_project_unpublished` reads "Removed from the shared gallery."** The activity records that a template or design system was unpublished, which takes it out of its organization's shared gallery. The label avoids the word "deleted", since deletion has its own type, `design_project_deleted`. The row links through `design_project_id`, a value such as "design_proj_01HX...".

**`design_project_version_restored` reads "Rolled back to a saved version."** The project's working tree returned to a previously saved version, and that version's files replaced the current files. The detail text states the replacement so that readers understand why recent files changed. Here too `design_project_id` identifies the project.

**`design_project_statement_accepted` reads "Chose to move projects to claude.ai artifacts."** This activity concerns a member at a HIPAA organization who was shown a statement about moving Claude Design projects to claude.ai artifacts and chose to make the move. The row prints `action`, the record of what the member chose to do, and it handles both possible values, "move" and "unspecified".

The row also prints `statement_id` unchanged. That field tells which statement the member was shown, as in "one-2026-11", and new wording receives a new value. The timeline therefore keeps no fixed list of accepted IDs and treats an unfamiliar one as valid. Grouping rows by `statement_id` separates members by the statement each of them saw.